**Justifying a week of work on shared instructions**

Gareth manages engineering at a property-management company. Three internal applications connect to the same Model Context Protocol (MCP) server, each with its own copy of the instructions for Claude, and results vary between them. He needs reasons to fund moving those instructions to the server.

MCP prompts, pre-built instructions that a server defines and clients request, address this. They bring four key benefits:

- **Quality control:** his team can test and refine prompts before users see them.
- **Consistency:** users get reliable results every time.
- **Specialization:** prompts can be tailored to the server's specific domain, in his case property documents.
- **Reusability:** multiple clients can use the same well-crafted prompts.

For Gareth, reusability means that the three applications request one prompt from the server instead of each keeping a separate copy.